Admin API keys, recognizable by the prefix `sk-ant-admin01-`, can call the Activity Feed, the Compliance API endpoint from Anthropic that lists an organization's activity. Compliance Access Keys, which begin with `sk-ant-api01-`, can call it as well. The permission requirement is the same for both: the key must carry the `read:compliance_activities` scope. The conditions under which a key carries that scope depend on the key type.